**How to give Claude a Google Drive file in a chat or a project**

Claude's Google Drive connector can bring a document into one conversation or into a project's knowledge, the set of files Claude can access when you chat in that project.

*For a single chat*

1. Click the plus sign in the chat interface.
2. Select "Add from Google Drive."
3. Search your recently accessed documents, or paste the document's URL.
4. Send your message. Claude accesses and processes the document to inform its response.

Several files can go into the same chat, provided that they fit within the conversation's context window.

*For a project*

1. Open the project and find the Files section.
2. Click the "+" button.
3. Select "Drive."
4. Search your recently accessed documents, or paste the document's URL.

This route works only in private projects. In a shared project, the Drive option is disabled.

*After the file is added*

Google Docs added either way sync directly from Google Drive. If you revise a planning document in Google Docs after adding it, Claude works with the latest version rather than the wording from the day you added it.

Check how much of the file's meaning is carried by pictures. The Drive connector reads Google Docs, Sheets, Slides, PDFs, images, and MS Office files, but when Claude reads a Drive file it extracts text content only. A diagram or screenshot embedded in a document is not processed.